Changing a deck or document that Claude has made does not depend on a single method. Asking in the conversation is one route, and leaving a comment for Claude is another. A user can also make the edit on the canvas or from a phone. These are the editing options that Anthropic gives for Claude artifacts.